# Review comments on a Claude Code plugin policy draft

The draft under review was written by an administrator who controls the organization's managed settings and exports Claude Code's OpenTelemetry events to an in-house backend.

> 1. Allowlist our approved marketplace sources. No further plugin controls are needed.
> 2. Chart community plugins by name from the plugin loaded event.
> 3. Use the Claude Code Analytics API to list our in-house, third-party-tier plugins by name.

**On item 1.** A marketplace is the catalog a plugin is installed from, and the allowlist governs those catalogs' sources. Managed settings provide separate controls that the draft should rule on explicitly. An administrator can turn off the `--plugin-dir` and `--plugin-url` flags and the `CLAUDE_CODE_PLUGIN_DIRS` variable. An administrator can also use `syncClaudeAiPlugins` to keep plugins from members' claude.ai accounts from loading in terminal sessions. Please add a line for each, whichever way you decide.

**On item 2.** The chart would collapse into one bar. By default the plugin loaded event writes `third-party` in place of community and third-party names, and the plugin installed event omits the name fields for those plugins. Setting `OTEL_LOG_TOOL_DETAILS=1` is how those names become visible in both events. Alternatively, take community names from the Analytics API, which reports official-tier and community-tier plugins by name.

**On item 3.** This one picks the wrong feed. The Analytics API labels every plugin outside the official and community tiers as `third-party`, which includes plugins from our own marketplace. To list them by name, use the OpenTelemetry events with `OTEL_LOG_TOOL_DETAILS=1` set.